**Letting Anthropic's recommendation pick the fallback model**

A developer who doesn't want to name replacement models can leave the choice to Anthropic's recommendation, which depends on the category of the refusal. A category lacking a recommendation gets no retry, so its refusal stands. On the Claude Messages API, with the server-side fallback beta sent, this behavior comes from giving `fallbacks` the string `"default"`, as this Python SDK call does:

```python
client = anthropic.Anthropic()

response = client.beta.messages.create(
    model="claude-opus-5-6",
    max_tokens=1024,
    messages=[{"role": "user", "content": "How do I prevent buffer overflows in C?"}],
    fallbacks="default",
    betas=["server-side-fallback-2026-07-01"],
)
```